Launch day for a concert-ticketing assistant begins with every request failing. The night before, a developer trying to cut token use flagged the whole tool list to load on demand, top to bottom. The Claude API now answers with status 400:

```json
{
  "type": "error",
  "error": {
    "type": "invalid_request_error",
    "message": "At least one tool must have defer_loading=false. All tools cannot be deferred."
  }
}
```

The flag is `defer_loading: true`, which keeps a tool out of context until Claude finds it with the tool search tool. Here it was set on every entry, the search tool included. The fix is to remove `defer_loading` from the search tool, which should never carry it:

```json
{
  "type": "tool_search_tool_regex_20251119",
  "name": "tool_search_tool_regex"
}
```

It also helps to leave the 3–5 most frequently used tools, such as seat lookup, non-deferred so Claude can call them without searching first.